**When `"standard"` does not hide credential locations**

You can set `sandbox.credentials.preset` to `"standard"` and still find that sandboxed shell commands read credential locations, such as `~/.azure`, that Claude Code's Bash sandbox hides by default. Commands that work today are also no guarantee, because the set of sessions that hide these locations can change. Explicitly configure every location that has to be hidden and every one that has to be readable. This exception concerns some sessions in the **Code** tab of Claude Desktop.